`auth may not work as expected` is how a Claude Code startup warning ends when two credential sources are set at once, one of the common problems when running through an LLM gateway. The warning names both sources and lists a step for each choice of credential, and you follow the step for the one you want to use. Older Claude Code versions word the same problem as `Auth conflict: Both a token (SOURCE) and an API key (SOURCE) are set`.